The message card reference in the team-chat skill of the partner-built Zoom plugin, kept in the anthropics/knowledge-work-plugins repository, documents the components used to build interactive messages for Zoom Team Chat chatbots. Its limitations table sets five ceilings. Message text can run to 4,096 characters, and button text to 40 characters. A field's key and its value are allowed 256 characters each. A dropdown can offer up to 100 options, and a single message can carry up to 5 buttons.